A warranty-lookup service for bicycles is being ported to several clouds for different retail partners, and its habit of passing manuals by link or by stored-file reference won't survive everywhere. Claude's PDF support is stable on these platforms, but some narrow how the `document` block may supply the file:

| Platform | Restriction |
| --- | --- |
| Amazon Bedrock | Base64 sources only |
| Amazon Bedrock (bedrock-runtime) | Base64 sources only |
| Claude Models on Google Cloud (Google managed) | Base64 sources only |
| Microsoft Foundry | `file_id` sources need a Hosted on Anthropic deployment |

On the first three, the developer downloads or reads the manual and sends it encoded inside the request, with `pdf_data` holding the base64 string:

```python
{
    "type": "document",
    "source": {"type": "base64", "media_type": "application/pdf", "data": pdf_data},
}
```

On Foundry, Files API references by `file_id` work only after confirming the deployment type.